**Before I ask our primary owner for a key for the release pipeline, I'd like to know exactly what `write:plugins` would let it do. What's the full list?**

In the Claude Enterprise Plugins API, an Enterprise Admin API key with `write:plugins` can call every `POST` and `DELETE` endpoint. That allows it to:

- create a plugin
- create a new version of a plugin
- change the served version, meaning the version members receive
- delete a plugin
- set and remove installation settings, which control who can use an organization-owned plugin
- set a marketplace's default installation setting
- validate marketplace content before the marketplace is connected

A pipeline that only uploads versions therefore holds a key that can also delete plugins and change who can use them. Reads are not part of this scope, so add `read:plugins` if the pipeline calls `GET` endpoints.